**Does the Zoom plugin in Anthropic's knowledge-work-plugins repo cover apps that live inside a meeting, or only bots and embeds?**

It covers apps inside the meeting too. The Zoom plugin, which sits under `partner-built/zoom-plugin` in the anthropics/knowledge-work-plugins GitHub repository, includes a use-case guide called "In-Meeting Apps." That guide is about building Zoom Apps that run inside the Zoom client while a meeting is under way. These apps appear within the Zoom meeting interface itself, and participants interact with them there. Polls, games and collaboration tools are the examples the guide names, and it includes sample code for a poll, a collaborative whiteboard and a meeting timer with an agenda.